Access that a script tried and failed to revoke is still live. A departing member whose removal from a Claude Console organization failed keeps their membership, and an API key whose deactivation failed keeps its earlier status. For this reason, one of the best practices for the Claude Admin API is to verify that each access-removing request succeeded before treating the access as gone.